A founder who handles sales herself is tired of drafts that read as if anyone could have sent them, and of weekly summaries that ignore which market she covers. She wants to know what the Common Room plugin does about this.

Its `Me` context guide tells Claude to personalize outreach and briefings with the user's name, title and role. Those details come from `Me`, the Common Room object representing whoever is currently authenticated, whose profile includes the full name, display name, job title and role. The guide offers two examples of putting them to use: referencing the user's territory in a weekly brief, and using the user's name in drafted emails. Personalization is the second of three uses that this partner-built plugin, in Anthropic's knowledge-work-plugins repository, lists for `Me` context.